The iubenda plugin for Claude is built for founders, agencies, and developers, according to its Claude marketplace listing. These are users who need to meet the requirements of the General Data Protection Regulation (GDPR), the EU ePrivacy Directive, the California Consumer Privacy Act (CCPA) and other US state privacy laws, and privacy rules across markets. The plugin generates privacy documents and sets up a cookie banner.